**Which field to read for the removed channel's identifier**

Code that needs the identifier of a Slack channel just removed from Claude Tag finds it twice in the Claude API response, and the two copies never differ. The field to read is `slack_channel_id`. The other one, `id`, is marked deprecated. Both belong to the `BetaClaudeTagDeletedSlackChannel` object that the beta Remove Slack Channel endpoint returns on success.